**If I set `--max-budget-usd` on `claude -p`, does background work get to finish once the budget is hit?**

It doesn't. A non-interactive Claude Code run normally stays open after Claude's turn to wait for background work such as background commands, subagents, workflows, and Monitor watches. But if you set a `--max-budget-usd` cap and the run reaches it, Claude Code stops whatever background work remains instead of waiting for it.

So the budget cap is one of the ways background work can end before it finishes or times out, separate from the default 10-minute cap on waiting.